**Forum thread: "`content[0]->text` throws since I switched from Opus 4.8 to Opus 5"**

*Question.* My recipe generator uses the Anthropic PHP SDK and has never sent a `thinking:` argument. It prints the reply with `echo $message->content[0]->text;`. That worked on Claude Opus 4.8. On Claude Opus 5 the line throws. What changed?

*Accepted answer.* The meaning of a missing `thinking:` changed. Opus 4.7 and 4.8 treat the omission as no thinking. Opus 5 has thinking on by default and runs it adaptively, deciding for itself when and how much to reason, just as if you had passed `['type' => 'adaptive']`. When it thinks, one or more thinking blocks come before the `TextBlock` in `$message->content`, so index 0 is not your text. Check every block's type first:

```php
use Anthropic\Messages\ThinkingBlock;

foreach ($message->content as $block) {
    if ($block instanceof ThinkingBlock) {
        continue;
    }
    if ($block->type === 'text') {
        echo $block->text;
    }
}
```

You can write `$block->type === 'thinking'` as the test too. The `instanceof` form has the advantage that it narrows the type for PHPStan.

*Follow-up.* I dumped `$block->thinking` and it is empty.

*Reply.* That is the omitted default of the `display` key, which applies to Opus 4.7+, Sonnet 5+, Fable 5/5.1/5.2 and Mythos 5/5.1/5.2. Opt in with `thinking: ['type' => 'adaptive', 'display' => 'summarized']` and you get summarized reasoning text.

*Follow-up.* Can I get the old no-thinking behavior back?

*Reply.* On Opus 5, yes, with a condition. It accepts `thinking: ['type' => 'disabled']` at effort `high` or lower, and `high` is its default effort. Pairing disabled thinking with `xhigh` or `max` returns a 400.